An interactive-fiction game keeps a long story history in a cached prompt. Ordinary scenes need quick replies, while the final mystery reveal must tie together dozens of earlier clues. The developer wants Claude to work harder for that one turn without losing the cache.

Per-message effort handles this. Effort is the Claude Platform parameter that controls how many tokens Claude spends when responding, normally set once per request with `output_config.effort`. Claude Fable 5.2, Claude Mythos 5.2 and Claude Opus 5.6 can also change the level mid-conversation through a per-message `output_config`, and doing it that way preserves the prompt cache.

With Claude Opus 5.6, the game could run routine scenes at the default `medium` and raise the level to `high` when the reveal arrives. Per-message effort is available only on supported platforms, so the developer should confirm that the game's platform is among them.